**Q: I heard the whole Claude 5 family forces thinking on. Does that include plain Claude Opus 5, or can my Java code still opt out?**

Claude Opus 5 still lets you opt out, with a condition. Thinking is on by default there, and sending `ThinkingConfigDisabled` through the Java SDK turns it off only when effort is `HIGH` or lower, which means `LOW`, `MEDIUM` or `HIGH`. Combining disabled thinking with `XHIGH` or `MAX` makes the Claude API return a 400. Effort is the depth setting inside `OutputConfig`, and Claude Opus 5 defaults to `high`, which falls within the accepted range.

What you heard applies to Claude Opus 5.5, Claude Opus 5.6 and Claude Sonnet 5.6. Those three models reject `ThinkingConfigDisabled` with a 400 whatever the effort level.